**Three sources of context-window clutter and their fixes**

Raw web material, a large tool catalog and stale history can each crowd Claude's context window. For search results and fetched web content, Claude can write and run filtering code before anything reaches the window, which is dynamic filtering. For a big catalog, Claude can look through it and bring in only the needed definitions, using the tool search tool. For aging tool results or thinking blocks in a growing Messages API conversation, the remedy is context editing.